**Which code an unattended run sees, and where it pushes**

Hiro, a mobile developer, finds an unfamiliar branch starting with `claude/` after an overnight automated job, and notices that the job ignored the work on his feature branch.

Both observations are normal for a Claude Code cloud scheduled task, a saved prompt that runs on Anthropic's infrastructure (research preview, formerly called a routine). Each run starts from a fresh clone of the default branch and pushes to a `claude/` branch, unless the prompt names another branch. If Hiro wants a different branch, he names it in the prompt.

One exception covers pull requests. When a GitHub pull request event triggers the run, the pull request's repository starts from the pull request's head commit instead of the default branch. This holds only as long as that repository is the first one in the scheduled task.